**Checking two dates at once: why reading the first call falls short**

A user asks a calendar agent what is scheduled on March 30 and on March 31. Neither lookup depends on the other, so `claude-opus-5-6` might request both in a single Claude API response. Python code that uses `next(...)` to take the first request would miss the second. The loop should instead visit each item in `response.content` and act on all those whose type is `tool_use`. Here `run_tool` is your own function that executes a tool.

```python
for block in response.content:
    if block.type == "tool_use":
        result = run_tool(block.name, block.input)
```